**Why some Managed Agents turns start their own trace**

When a workflow run ends and that starts a turn, the Claude API's OpenTelemetry span for the turn has no parent and opens a new trace. The same holds for any trigger other than a session request, another thread's turn or a retry. Retries after `session.thread_status_rescheduled` land beside the original attempt, under the same parent. A turn set off by another thread's turn, or by its reply, nests under that turn's span. The span in all these cases is `anthropic.session.turn`.